**Background compaction: status and beta header**

Background compaction runs a request for a conversation summary while the conversation continues on its full history, then swaps the summary in when it arrives. It is in beta on select Claude models, works through the Messages API, and requires the beta header `compact-2026-09-04`. In the Python SDK, the header goes in `betas`. Here `history` is the list of messages so far:

```python
import anthropic

client = anthropic.Anthropic()
summary = client.beta.messages.create(
    model="claude-opus-5-6",
    max_tokens=16000,
    betas=["compact-2026-09-04"],
    messages=history.copy(),
    compaction={"type": "summarize"},
)
```

An application runs this call with its language's concurrency tool so that turns continue meanwhile.